A tech lead named Henrik keeps a wiki page of setup commands that every new hire must paste so that Claude Code gets the team's extra tools. The page drifts out of date, and two developers already have different setups.

Claude Code stores MCP (Model Context Protocol) servers at three scopes: local, project and user. Every one of those configuration files describes server entries in the same JSON format. Local and user entries live in `~/.claude.json` and are private to one person. The project-scope file, `.mcp.json` in the project root, is available to everyone who clones the project.

That makes `.mcp.json` the file most worth writing by hand. It is checked into the repository, where it serves as configuration-as-code for the team. Henrik creates it in the project root, commits it, and teammates who clone the repository and start Claude Code get a prompt to approve the servers.